**Didn't tl;dv's meeting summaries get twice as fast with Claude?**

The reported gain is smaller than that. According to Anthropic's case study on tl;dv, the meeting intelligence platform, users experienced a 50% increase in summary generation speed after Claude was integrated, which let them reach key meeting insights sooner. The study calls this a rapid "time to aha moment," and it says the shorter wait significantly boosted customer satisfaction. Among its headline results, the same figure appears as "50% faster summary generation."